**Which AWS credential signs the server's Bedrock calls**

A task role, a pod identity, or, on a workstation, `AWS_PROFILE` or `AWS_ACCESS_KEY_ID` can each supply the credential that a self-hosted Claude Managed Agents server uses for Amazon Bedrock. The server takes what the AWS SDK's default credential chain discovers on its host and signs with that. To route model calls this way, give the `inference:` block of the settings file a `region`, for instance `us-east-1`, along with `provider: bedrock`.